# Worked example: from a disabled `.mcpb` install to an approved Claude desktop extension

Dana works in an organization on Claude's Team plan. Her colleague Ravi has written a desktop extension, a local Model Context Protocol (MCP) server that runs inside the Claude desktop app. He built the server, bundled it with MCPB (MCP Bundles) using the documentation at https://github.com/modelcontextprotocol/mcpb, and tested it locally. The last stage of the authoring workflow, deploying it to the organization, has not happened yet.

Ravi sends Dana the `.mcpb` file, and she installs it by dragging it onto the **Extensions** page. Later, the extension's entry reads **Disabled**, with the message **Not allowed in your current organization.** Those labels tell her that Claude Desktop has turned the extension off.

The fix belongs to an Owner. In general, a member asks an Owner to allow a disabled extension. Because Dana's copy came from an `.mcpb` file, her request is more specific: she asks the Owner to upload the extension and add it to the allowlist, so that it can be installed from the directory.

After the Owner has done that, Dana, signed in to claude.ai, installs the uploaded version:

1. She goes to **Settings > Desktop app** and selects **Manage** beside **Extensions**. Had her **Settings** menu included an **Extensions** row, she would have selected that row instead.
2. She selects **Browse extensions**.
3. She picks the extension that her organization uploaded.
4. She selects **Install** and confirms.